`openssl genpkey` creates the signing key for agent identity, the self-hosted Claude Managed Agents feature in which the server signs tokens that name an agent. From the top of the extracted archive, run:

```bash
mkdir -m 700 agent-identity
openssl genpkey -algorithm RSA -pkeyopt rsa_keygen_bits:2048 -out agent-identity/signing-key.pem
```

The result is a 2048-bit RSA key in a directory with mode `700`. Avoid running these commands and the public key export a second time. Doing so can overwrite the key and publish another one, after which receivers, the MCP servers or gateways that check tokens, refuse your servers' tokens.